A developer at an Enterprise customer maintains a script that collects records of Claude sessions from the company's Microsoft 365 apps. One department is moving to Google Sheets, and she expects to need new endpoints and keys.

On Enterprise plans, sessions from Claude for Google Workspace (the beta sidebar in Docs, Sheets, and Slides) are available through the Compliance API. They are captured and returned through the same endpoints and Compliance Access Keys as Claude for Microsoft 365, so she keeps using those. Sessions include prompts, responses, tool calls, and the edits Claude made. Customer-managed encryption keys (CMEK) are also supported for Enterprise: conversation data that Anthropic stores is encrypted under the customer's key, with no extra configuration.